**Q: I pay for Max, so I should have Projects in Claude Code by default, right? I can't find it anywhere and I'm wondering if I broke something.**

Being on Max makes you eligible, but it doesn't guarantee that the feature is on. Claude Code Projects, where Claude runs a stream of related work as parallel threads, is in public beta. On Pro, Max, and Ultra plans, a missing **Projects** item can mean that Anthropic has not turned Projects on for your account.

Before you conclude that, check every place the item can appear: the sidebar at claude.ai/code, the Code tab of the desktop app, the **More** menu, and the tabs in **Your library**.